Amazon Bedrock and Amazon Bedrock (bedrock-runtime) are separate platform entries for Claude vision (image input), and their Messages API restrictions match: base64 image sources only, at most 5 MB per base64-encoded image, and a lower total request size. They part ways on agents. Amazon Bedrock additionally lists vision in Claude Managed Agents for all models, again with base64 sources only, while Amazon Bedrock (bedrock-runtime) has just the Messages API entry.